**Q: I came across something called Extend in the Claude marketplace. What is it?**

Extend is a plugin listed in the Claude marketplace under the tagline "Turn documents into structured data". Its listing says that it lets you parse, extract, classify and split documents from chat, so you ask for the document work in a conversation. The listing expands on those four verbs with concrete tasks: pulling fields, tables and line items out of files, identifying document types, and breaking a bundle into separate documents. It also mentions filling PDF forms. The marketplace page for Extend has an "Add to Claude" link and lists the plugin's tools, such as `classify_document` and `create_extractor`.